**Which input field says what action Claude wants?**

I'm hunting for something like an `action` key inside the input of `computer_toolset_20260801` calls so my Python code can switch on it.

**Answer:** Switch on the block's `name`, which is the member tool, and use `input` for its arguments. A dispatcher for the Claude API's computer use tool, calling handler functions you write:

```python
def handle_computer_action(name, tool_input):
    match name:
        case "screenshot":
            return capture_screenshot()
        case "left_click":
            return click(tool_input.get("coordinate"))
        case "type":
            return type_text(tool_input["text"])
    raise ValueError(f"Unknown or unimplemented member: {name}")
```

`type` reads its string from `tool_input["text"]`. Any member without a `case` reaches the `ValueError`, which the caller should catch and report as an `is_error` result. All 17 members are enabled by default, so add cases as needed.